**Q: I heard that v2 of the Claude Go SDK reworks message types. Our code only uses `NewUserMessage` and `ToParam`. Do we have to rewrite all of it, and will the request bodies look different?**

Code that builds messages through the helpers can stay as it is. Although v2 (API version `2026-10-21`) turns `MessageParam` and `BetaMessageParam` into unions with one type per role, `NewUserMessage`, `NewAssistantMessage`, and `NewBetaUserMessage` behave as they did in v1. So do the `ToParam` methods on `Message` and `BetaMessage`.

The JSON sent for your messages also matches v1, with one exception: the keys of a beta system message come in a different order. The edits fall on other code, such as `MessageParam` struct literals and reads of `message.Role` or `message.Content`.